**Q: Is there a ready-made backend for issuing Zoom cobrowse tokens, or do I have to build one from scratch?**

There is an official sample at github.com/zoom/cobrowsesdk-auth-endpoint-sample. The Zoom Cobrowse SDK get-started guide in the Zoom plugin for Claude (Anthropic's knowledge-work-plugins repository) recommends it as the token server, since JSON Web Token signing must happen server-side to protect the SDK Secret.

Setup has four parts: clone the repository, install dependencies, create a `.env` file and start the server.

```bash
git clone https://github.com/zoom/cobrowsesdk-auth-endpoint-sample.git
cd cobrowsesdk-auth-endpoint-sample

npm install

cat > .env << EOF
ZOOM_SDK_KEY=your_sdk_key_here
ZOOM_SDK_SECRET=your_sdk_secret_here
PORT=4000
EOF

npm start
```

The `.env` file holds `ZOOM_SDK_KEY`, `ZOOM_SDK_SECRET` and `PORT`, which is 4000 in the guide. The server runs on the base URL you configure for your token service.